**Clearing the way so the sandbox chart can be installed again**

When self-hosted Claude Managed Agents needs its sandbox chart reinstalled, the objects Helm can't update are deleted first, followed by Helm's record of the release. The install and a deployment restart come after. Run everything at the top level of the release archive that matches your server:

```bash
kubectl -n cma delete sandboxtemplates,sandboxwarmpools --all
kubectl -n cma delete secret -l owner=helm,name=cma
helm install cma kubernetes/chart --namespace cma -f cma-values.yaml --wait
kubectl -n cma rollout restart deployment
```

Namespace, release, values files, and `--set` options must be those of the environment being repaired. The release name has to change in the label selector too, at `name=cma`.